**Monthly API credits on Claude plans**

Monthly API credits are credits offered for three Claude plans: Max, Ultra, and Team. They are shown in the Claude Console, in the Console organization linked to the plan, under Settings > Billing. Each one is listed there with its amount and expiry date, and usage in that organization is never charged to the Claude plan.